**Exercise: how long will this short-term API key last?**

Requests to Claude Platform on AWS, the Anthropic-operated route to the Claude API through AWS, are normally signed with SigV4. Where signing isn't practical, as in a browser or a simple script, a short-term API key works instead. You mint it with the token-generator package for your language. It lives for whichever is smallest: the duration you request, the time until the underlying AWS credential expires, or 12 hours.

Find the lifetime for each row before reading the last column.

| Requested | Credential expires in | Key lasts |
|---|---|---|
| 2 hours | 8 hours | 2 hours |
| 10 hours | 45 minutes | 45 minutes |
| 24 hours | 36 hours | 12 hours |

The first row is limited by the request, the second by the credential, and the third by the 12-hour cap.

In Python (`pip install -U "anthropic[aws]"`), the minted key goes in as `api_key`:

```python
from anthropic import AnthropicAWS

short_term_key = "..."  # output of the token generator

client = AnthropicAWS(api_key=short_term_key)
client.messages.create(
    model="claude-sonnet-5-6",
    max_tokens=1024,
    messages=[{"role": "user", "content": "Hello"}],
)
```

Two details of this script deserve attention. The constructor receives no region and no workspace ID, so `AWS_REGION` and `ANTHROPIC_AWS_WORKSPACE_ID` must be set in the environment, since both values are required and neither has a fallback. The model is written as plain `claude-sonnet-5-6`, because this platform takes first-party IDs and the `anthropic.` prefix used on Amazon Bedrock must not be added.